# Handoff note for the next owner of the code-migration agent

You are inheriting a service built on Claude Managed Agents. Its primary agent splits a repository into modules and delegates each one to a subagent, and every agent works in a separate session thread. Four platform facts shape how it operates.

**It depends on a beta.** Requests use the beta header `managed-agents-2026-04-01`. Session threads are available in beta on the Claude API, Amazon Bedrock, Claude Platform on AWS, and Claude Models on Google Cloud (Anthropic managed). Our primary agent runs `claude-opus-5-6` and the workers run `claude-sonnet-5-6`. Other supported choices include `claude-fable-5-2`, `claude-mythos-5-2`, `claude-haiku-5-5`, `claude-opus-4-8`, `claude-sonnet-4-6`, `claude-haiku-4-5-20251001` and `claude-opus-4-5-20251101`.

**One subagent definition can fill many slots.** The primary agent may call the same worker repeatedly, and each copy is a thread associated with the same `agent`. A session holds at most 25 child threads at a time. A worker that has gone idle still occupies its slot until someone archives it. The primary thread, advisor consultation threads and workflow run threads are not counted.

**Spending is pooled.** The session budget is a single cap that all threads share, and its amount is in cents, so "500" means $5. Cost is priced per thread at the model serving that thread, so the Opus and Sonnet threads each draw at their own model's prices. As the cap is reached, threads pause independently of one another.

**Transcripts stay around.** Sessions are stateful resources, and a transcript persists until we delete it. Managed Agents is not eligible for zero data retention (ZDR); the one exception is self-hosted Managed Agents under Legacy ZDR.